Anthropic's Claude Platform example "Retrying a refused request on another model" is built from three steps. In the first, your own code detects that a request came back as a refusal, meaning the Claude model declined it. In the second, your code sends that request to a second model. In the third, the conversation is kept on the second model. The first step happens in the developer's own code, which is where the refusal is detected before the request goes elsewhere.